**Q: We've been approved as an Enterprise Frontier Safeguards platform on Amazon Bedrock. Is that it, or is there work per customer?**

There is work per customer. You repeat onboarding for every end customer who uses Enterprise Frontier Safeguards (EFS), once their S3 bucket and KMS key have been chosen or set up. It starts in this order:

1. Check that the customer is on Anthropic's eligibility list.
2. Create their user profile, which identifies them to Anthropic.
3. Wait for Anthropic to approve the profile.
4. Create a Bedrock project for that customer alone.
5. Link the project to the profile.

After these, you save the bucket and key on the project and turn on EFS for it.